**Q: If `get_rounds_of_funding_from_identifiers` comes back empty, the company simply hasn't raised anything, correct?**

Not according to the funding-digest skill in the S&P Global plugin (Anthropic's anthropics/financial-services repository). Its Rule 1 is never to trust an empty result without a fallback when you expect the company to have data. The first step is to retry with the legal entity name or the `company_id`. The second is to verify that the company exists in S&P. If you skipped Rule 0, the skill's up-front validation of every identifier, make that call now:

```
get_info_from_identifiers(identifiers=["Company"])
```

Should this also return empty, the skill says the company may be too early-stage or not yet indexed.